**Q: First time asking for a critique through the design-critique skill in Anthropic's Design plugin, and I'd love to not waste the round. How should I phrase my request to get useful comments?**

The skill offers users three tips. Share the context, because a line such as "This is a checkout flow for a B2B SaaS" helps make the feedback relevant. Specify your stage, since early exploration gets different feedback than final polish. Ask for a focus when one area matters most to you: a request such as "Just look at the navigation" gives you more depth on that one area. A single message can carry all three alongside your Figma URL, screenshot or description.